**How do I match analytics rows to the plugins my organization owns?**

*I manage our plugins through the Plugins API and want to join that data to usage numbers.*

Join on `organization_plugin_id`. In the Claude API's beta Get Plugin Usage response (`GET /v1/organizations/analytics/plugins`), this field holds the ID of your organization's own plugin that matches the row, and it is the same ID the Plugins API uses. It is null when nothing matches or when the ID is unknown.

The match is not perfectly exclusive: usage reported under that ID may include other plugins that share the same name. Also plan for a change, because a future API version will move this ID into the `plugin_id` field.